A small software team sells a desktop program for coordinating building inspections. The program is written with Electron, and inspectors keep asking to hold video calls with contractors without switching to another window. The lead developer wants guidance on putting Zoom meetings directly inside the program.

The Zoom plugin covers this case. It is a partner-built Claude plugin, kept in the anthropics/knowledge-work-plugins GitHub repository, for planning, building and debugging Zoom integrations. Under its general skill it has a use case called "Electron Meeting Embed", stored at `partner-built/zoom-plugin/skills/general/use-cases/electron-meeting-embed.md`. That use case is the flow to follow when Zoom meetings need to be embedded inside a desktop Electron application. It says when the flow applies, names the skills to chain together, and lays out a typical sequence that runs from backend signing through to SDK cleanup.